Policy changes tend to arrive as a single sentence from the policy team rather than a rewritten document. The Claude Cookbook's Python content moderation pipeline handles such a change without modifying the rules already in use: it leaves the current ruleset untouched and builds a new version containing the old rules plus the additions. This append-only practice, in which rulesets are versioned artifacts, comes from "Content policy enforcement with Claude", published on August 13, 2026.